An IT administrator, Fatima, sees a per-minute cap for the marketing team's workspace and cannot tell whether a colleague set it on purpose or whether it is simply the company-wide number. Comparing figures by eye is her only method so far.

The Claude API's List Workspace Rate Limits endpoint labels the origin of every value. Each item in an entry's `limits` array has a `source` object. Its `type` is `workspace` when a workspace-level override is stored, and `organization` when no override is stored, so that the organization's value applies.

```json
"source": { "type": "organization" }
```

Values marked `organization` are listed only when the `include_inherited` query parameter is `true`. That parameter defaults to `false`, so a plain request shows Fatima only values whose `source.type` is `workspace`. She adds `include_inherited=true` and reads `source.type` to separate deliberate overrides from inherited values.